**Decision guide: Batch API or standard requests for a Claude eval run?**

The deciding question is whether anyone is waiting for the answer. Use standard requests where someone is, and the Batch API where no one is.

| Eval job | Who waits | Python call |
|---|---|---|
| Smoke eval, the small subset of cases run on each pull request | A merge | `client.messages.create(...)` |
| Full suite, run whenever the prompt or the model changes | No one | `client.messages.batches.create(...)` |

**What the batch saves.** The Batch API runs requests for half the usual price, on both input and output tokens. Claude Academy measured one pass through the 50 cases of its example eval, built for a fictional firm called Meridian. These figures date from August 2026, so check current prices before relying on them.

| Model | Standard price | Batch API price |
|---|---|---|
| Claude Haiku 4.5 | $0.0468 | $0.0234 |
| Claude Sonnet 5 | $0.1301 | $0.0650 |
| Claude Opus 5 | $0.3432 | $0.1716 |

**What the batch asks in return.** Answers do not come back immediately. You collect them later, usually within the hour, which suits a full suite but not a check that holds up a merge.

A batch also has a time limit. If it is not done within 24 hours it expires, and each expired request costs nothing but returns no answer. A run can therefore come back with fewer answers than requests. Before scoring, read the batch's `request_counts`, which tallies how many requests ended each way and reveals a short run.

In an eval pipeline, this leaves only the smoke eval on standard requests.